Once a root cause has been identified, a debugging session in Anthropic's Engineering plugin turns to the remedy. A fix is proposed and explained, its side effects and edge cases are considered, and tests are suggested so that the bug does not come back as a regression. The `/debug` skill in the knowledge-work-plugins GitHub repository labels this closing stage Step 4, Fix.